**Heard that header handling changed in `anthropic` 1.x, so I was about to lowercase every header name in our Python services. Necessary?**

Skip that work. The change is that the `anthropic` Python SDK 1.x merges `default_headers`, `extra_headers`, `with_options(default_headers=...)` and `ANTHROPIC_CUSTOM_HEADERS` without regard to casing, and most projects coming from 0.x have no header code to edit. Two patterns need a fix. The first is a header name spelled in two casings where your code counted on both lines being sent. Only the later entry survives now, so send one comma-joined value. The second is a `bytes` header value, which now raises and has to be converted with `.decode()`. If a scan of your header code finds neither pattern, leave it as it is.